# A Conversation Between Two Engineers About Warming Claude's Prompt Cache

Noor had drafted a startup job that sent `max_tokens: 0` requests to the Claude API. Such a request, a pre-warm, writes the prompt cache without generating a reply. She asked Felix to look at her three targets.

**Noor:** First is the chat assistant in our storefront. It has a long system prompt shared by everyone.

**Felix:** That one qualifies. You pay a cache-write charge now to cut time to first token on the next real request, and three things must all be true. Shoppers feel the first delay, the shared prefix is big enough that a cold write is noticeably slow, and you have a moment after each deploy to send it. A background job would fail the first test.

**Noor:** Second is the gift recommender. Its prompt begins with each shopper's wish list.

**Felix:** Then the prefix varies per user and nothing shared exists to warm. Drop it. I'd also drop your short tagging prompt: for a small prefix, or one below the cacheable minimum, the cold-write penalty is negligible.

**Noor:** Third, I wanted to warm all our seasonal campaign prompts in case someone opens one.

**Felix:** Every distinct prefix is a ~1.25× write. Warming many on speculation can cost more than the latency you save.

**Noor:** Back to the chat assistant. Traffic comes in bursts, and it can sit idle for half an hour.

**Felix:** Those gaps exceed the default 5-minute TTL, the entry's time to live, so one pre-warm at deploy won't last. You have two options. Schedule a re-warm just under the TTL, or switch to `ttl: "1h"` and re-warm less often.